"There was an error logging you in" is an example of a generic login error that can appear when signing in to a Claude account. Three troubleshooting steps address it: make sure no VPN is in use when accessing Claude, disable any browser extensions that are currently active, and clear the browser's cache and cookies. If the error remains after those steps, check the Claude status page at status.claude.com for active incidents.